A trade journalist writing about technology in accounting wants to know who inside a large firm actually owns its AI effort. At Armanino, as Anthropic's customer case study describes it, that person was AJ Yawn, Partner in Charge for Product and Innovation. He led an initiative to change an industry pattern in which audit, tax and consulting services were highly manual and often gave clients limited visibility. "We want to lead the industry on adopting AI for critical accounting workflows," Yawn said. His team of software engineers was building a platform meant to put AI capabilities within reach of everyone at the firm, from auditors to consultants. The journalist can quote him directly and attribute the platform plan to his team.